**Q: A run went sideways and I just want to look at what happened. Do I have to write a script to dump the events from Claude Managed Agents?**

No script is needed. The Console has a session viewer for Claude Managed Agents (beta) that lets you inspect a session without code. It shows the transcript, per-tool stats, the cost and the session's threads.

The viewer also supports deep links to a single event through a query parameter:

```
?event={event_id}
```

Replace `{event_id}` with the ID of the event you care about. That is handy when you want a teammate to look at one specific tool call in a long transcript.